# How to approve a connector request with the Claude Admin API

Members of a Claude Enterprise organization can ask for a connector listed in the connector directory, and their requests for one listing are gathered into a Connector Request. The Approve Connector Request endpoint answers them all at once: it enables the connector for the organization and approves every member who is waiting on it.

**1. Check that the organization qualifies.** The endpoint belongs to the Connectors API, which is in beta and open to Claude Enterprise organizations only. Claude Platform (Claude Console) organizations cannot use it, and neither can organizations with HIPAA readiness enabled.

**2. Get the right credential.** The call accepts an Admin API key that has the `write:connector_requests` scope.

**3. Find the listing ID.** The path takes `directory_connector_id`, the ID of the connector's listing in the directory. It starts with `mcpd_`, and you can copy it from `directory_connector.id` on a Connector Request or on a Connector Request Block (the setting that stops members from asking for a connector).

**4. Send the request with the beta header.** Authenticate with the key from step 2 and replace `mcpd_...` with the real ID:

```http
POST /v1/organizations/connector_requests/mcpd_.../approve
anthropic-beta: ce-connectors-2026-09-16
```

The header is required on every request. Leaving it out produces a `404`, the same response that a nonexistent endpoint gives, so check the header first when a correct-looking path is not found.